The SuperMe connector for Claude offers more than asking a business question to find experienced people. Its Claude marketplace listing names three further options. Users can search profiles and work groups, they can put questions to individual SuperMe profiles, and they can talk to their own profile. Search therefore covers two kinds of object, profiles and work groups, while conversation can be directed at another person's profile or at the user's own.